A prefilled assistant turn that closes the `messages` list has to go when a Claude Opus 4.1 or Claude Opus 4.5 request is ported to the newer Opus model. Those requests, and Claude Opus 4.6 requests too, must also stop sending a thinking budget or any sampling parameter (`top_k`, `top_p`, `temperature`). The model that rejects all of these in the Messages API is Claude Opus 5.6, on which thinking is always on.